**Quick one: are the Claude Console and Claude for Excel under zero data retention?**

Neither is. Legacy zero data retention (Legacy ZDR), the arrangement under which Anthropic does not store prompts or responses at rest after an API response is returned (except to comply with law or combat misuse), excludes any usage in the Claude Console. Playground is part of that exclusion, so a prompt you run there is outside the arrangement even when your organization has Legacy ZDR for the Claude Messages API.

Claude for Excel is not currently ZDR-eligible. For the latest eligibility of either product, check your contract terms or ask your Anthropic account representative.